# How to attribute Claude Code cost by session, prompt, and agent at a gateway

An LLM gateway can break down Claude Code usage from request headers alone.

1. **Group by session.** Log `x-claude-code-session-id`, a unique identifier for the current Claude Code session. Aggregating on it collects all of a session's requests with no need to parse request bodies.

2. **Separate parallel agents.** A subagent is an agent that Claude Code spawns inside the session. Its requests carry `x-claude-code-agent-id`, and other requests do not. Pair the agent ID with the session ID to assign cost to each agent running in parallel.

3. **Record nesting.** When one agent spawns another, the nested agent's requests include `x-claude-code-parent-agent-id`, which names the agent that spawned it. Only nested agents send this header.

4. **Account for ID lifetimes.** Every spawn of a subagent gets a newly generated ID, so two runs of similar work appear under different IDs. Teammate agents, meaning the named members of an agent team, are different: each keeps a stable, name-based ID when it reconnects.

5. **Group by user prompt.** `x-claude-code-prompt-id` is a random UUID for the user prompt that a request serves. All requests serving that prompt share it, including the turns of subagents the prompt started. A request that isn't attributed to a prompt leaves it out, so plan for rows with no value.

Step 5 has prerequisites. The prompt ID needs Claude Code v2.1.283 or later, and it is a gateway hint header, one of Claude Code's per-request routing hints. At a custom base URL these are off until `CLAUDE_CODE_GATEWAY_HINT_HEADERS=1` is set.